**Two of Invesco's claims compared: the Invesco for Advisors listing**

The Claude marketplace listing for the Invesco for Advisors plugin contains two statements from Invesco, both addressed to advisors. One describes what an advisor gets by connecting with Invesco. The other explains why Invesco says it exists.

| | The offer | The stated purpose |
|---|---|---|
| Form | An invitation to connect with Invesco | A statement beginning "We exist to help you and your clients succeed" |
| Means | Solutions and practice support | Solving investing problems |
| Items listed | Three | Four |
| Contents | Simplify complexity; strengthen client outcomes; grow what matters for the business | Make better-informed portfolio decisions; find clearer ways to navigate changing markets; strengthen client conversations and relationships; bring practical thinking to the challenges of building a successful practice |

Clients appear in both statements, with a different focus. The offer speaks of strengthening client outcomes, while the purpose speaks of strengthening client conversations and relationships. The advisor's business also appears twice: as something to grow in the offer, and as a practice to be built successfully in the purpose. Portfolios and markets are named only in the statement of purpose, and simplifying complexity is named only in the offer.

Invesco words the offer as a possibility, saying that its solutions and practice support "can help" advisors reach those three results. Both statements expand on the short description that heads the listing, "Tools to help solve your investing and business challenges." The plugin can be added to Claude from its page at claude.com/marketplace/plugins/invesco-for-advisors.